**Q: What's on page 2 of the initiation report template in anthropics/financial-services?**

Page 2 is the table of contents. In the Equity Research Initiation Report Template, used by the initiating-coverage skill in Anthropic's equity-research plugin, it lists eight main sections in this order: Executive Summary; Investment Thesis & Risks; Company Overview; Growth Outlook & Drivers; Financial Analysis & Performance; Industry Overview & Competitive Landscape; Valuation Analysis; and Appendices & Disclosures. The contents page thus puts the thesis and risks ahead of the company background, places industry analysis after the financials, and makes Valuation Analysis the last section before Appendices & Disclosures.